**How the Sentry autofix quickstart turns an error into a pull request**

The Sentry autofix quickstart, found at `managed-agents/sentry-autofix` in the GitHub repository `anthropics/claude-quickstarts`, is a long-running Node server built on Hono. It connects Sentry's error reports to Claude Managed Agents.

Work begins when Sentry posts a signed `issue` / `created` webhook to `/webhooks/sentry`. The file `src/app.ts` checks the signature with HMAC and lets only `issue.created` events through. It passes the issue to `src/fixer.ts`, which opens one session per issue. The command `npm run fix -- <SHORT-ID>` takes the same path with no webhook involved.

Each session comes from a `sessions.create` call that sets five things:

- the repository, mounted as a `github_repository` resource;
- the Sentry MCP `mcp_oauth` credential, attached through a vault in `vault_ids`;
- a dollar budget;
- the kickoff message, in `initial_events`;
- `metadata.sentry_short_id`, which serves as the dedupe key.

Inside the session, the issue-fixer agent, which runs on an Opus model, has the bash, read, edit and grep tools. From the Sentry MCP server it also has `get_sentry_resource`, `search_*` and `analyze_issue_with_seer`. It reads the issue and the analysis from Seer, Sentry's root cause tool, then reproduces the bug, fixes it and pushes a branch named `autofix/<short-id>`.

The agent does not open the pull request. It calls the custom tool `open_pull_request`, which reaches the host as an `agent.custom_tool_use` event carrying `branch`, `title` and `body`. The host then calls the GitHub REST API with its own token, chooses the repository and base itself, and writes the "Fixes <short-id>" line. Its reply is a `user.custom_tool_result` containing the pull request URL or an error.